Case-retry semantics are the rules deciding which attempt's grade, transcript and usage land in the results when a Claude app eval runner re-runs a failed case. They should be explicit. The recommended default is strict scoring per attempt: a case that passed only on retry is a fail unless the user decides otherwise. Every attempt is counted in cost.